**Desktop extensions for tools on your computer**

A desktop extension connects Claude to a tool through the Claude Desktop app and runs locally. It is the right choice when the tool itself runs on the user's computer, for example a local file or folder, a database on localhost, or a desktop application. The trade-off is reach: a desktop extension is available only in Claude Desktop and Claude Code, not on web or mobile.